**Certificates made by the MCP Tunnels setup binary**

The setup binary (`setup init` and `setup renew-cert`) for MCP Tunnels, the private beta feature connecting Claude to private-network MCP servers, produces compliant certificates automatically. Its CA uses ECDSA P-256 and is valid for 5 years. Its server certificate uses RSA 4096-bit, carries a wildcard subject alternative name (SAN) and is valid for 90 days. Organizations that rely on the binary can skip the manual certificate requirements, which apply when certificates are issued through an organization's own PKI.